**How to set up the "Tool search with embeddings" notebook in Python**

These steps prepare an environment for the Claude Cookbook recipe "Tool search with embeddings", which uses the Anthropic Python SDK. You should already be comfortable with Python functions, dictionaries and basic data structures, and have a basic understanding of Claude tool use.

1. Install the four packages in a notebook cell. The `--only-binary` option avoids build issues with pythran, and `-q` keeps the output short. You may need to restart the kernel before the updated packages are usable.

```python
%pip install --only-binary :all: -q anthropic sentence-transformers numpy python-dotenv
```

2. Put your API key in a `.env` file.

```
ANTHROPIC_API_KEY=your_key_here
```

3. Load the environment, then create the Claude client and the embedding model.

```python
import anthropic
from dotenv import load_dotenv
from sentence_transformers import SentenceTransformer

load_dotenv()

MODEL = "claude-sonnet-5-5"

claude_client = anthropic.Anthropic()

embedding_model = SentenceTransformer("sentence-transformers/all-MiniLM-L6-v2")
```

Each line in step 3 has one job. `load_dotenv()`, from python-dotenv, reads the `.env` file into environment variables. `anthropic.Anthropic()` is called with no arguments because it picks up the API key from the environment. The `MODEL` constant holds the Claude model name in a single place so that it is easy to update.

The last line loads a second, separate model that produces embeddings, the numeric vectors used for semantic search over tools. The recipe's choice, all-MiniLM-L6-v2, is lightweight and yields embeddings with 384 dimensions. It is downloaded from HuggingFace the first time you use it.